**Shutting off Claude Code fast mode completely**

Fast mode in Claude Code trades a higher per-token price for lower latency, which suits live debugging better than cost-sensitive workloads, batch processing or CI/CD pipelines. Someone who wants the feature disabled altogether, and not just toggled off with `/fast`, can do it through the environment. The variable for this purpose is `CLAUDE_CODE_DISABLE_FAST_MODE`, and the value to give it is `1`:

```bash
CLAUDE_CODE_DISABLE_FAST_MODE=1
```